A fantasy football assistant written in Go works well on the day a player-stats sheet is uploaded to Claude. Two days later, every question about that sheet comes back as a failure. The stored file ID has not changed, and the upload code gave the sheet a 24-hour lifetime.

The cause is expiry in the Claude Files API. A message that references an expired file fails. The upload set `ExpiresInSeconds: anthropic.Int(86400)`, which counts from the moment of upload, so the ID outlived the file's usable period.

In the Anthropic Go SDK (`client.Files`, no beta header, SDK 1.65.0 or later), the upload result includes `ExpiresAt`. The assistant can save it beside the ID and check it before sending a message. Expiry can't be changed later, so a sheet needed all week should be uploaded with a longer value, up to 7,776,000 seconds.